# Answering every tool request in a Rust MCP client

Suppose a reply from Claude asks for three tools and one of the calls fails on the MCP (Model Context Protocol) server. The Rust client in the "Build an MCP client" tutorial (2026-07-28 docs version) still sends back three results, never two. Each request arrives as a `tool_use` block, the client runs it with `session.call_tool(params)`, and it links the outcome to the request by copying the request's `id`:

```rust
let id = tool_use
    .get("id")
    .and_then(Value::as_str)
    .context("tool_use block has no id")?;
```

That `id` becomes the `tool_use_id` of a `tool_result` block, and no `tool_use` may be left without one, whether its call succeeded or not.